A note that reads well on a phone is brief, spaced clearly and focused on quick-reference information. Claude's normal file output is structured differently from what Apple Notes needs, so the user should request this format explicitly: abbreviations, quick-reference content first, and the HTML line break tag `<br>` between lines and sections. This applies when Claude saves notes from the Mac desktop app with the "Read and Write Apple Notes" extension. The request can include wording like this:

```
Use HTML <br> tags for line breaks. Use abbreviations and keep it scannable. Optimize for mobile, not desktop.
```